A Claude organization with seven enabled and three disabled OpenTelemetry destinations has reached its maximum, since the cap of 10 counts both kinds. Two more ceilings apply within a single destination: up to 1,000 workspaces can be selected for it, and an endpoint URL can't exceed 2,048 characters. These numbers are limits of the Claude API's telemetry destinations, which tell the API where to send spans.